Peer-reviewed publications from PubMed/PMC and conference abstracts from society meetings together make up 43M+ records in one of the Amass Connector's data collections, according to its listing in the Claude marketplace. Amass calls these collections Cores, and the one that gives Claude this body of publications and abstracts is named BioMedCore.